**I've been building with LLMs for a while, and most courses give tool calling one quick demo. How deep does Claude with Amazon Bedrock on Claude Academy go?**

It goes well past a single demo. The "Tool use" section begins with an introduction and then takes the cycle one step at a time: tool functions, JSON Schema for tools, handling tool use responses, running tool functions and sending tool results.

Later lessons build on that with multi-turn conversations with tools, adding multiple tools and batch tool use. Two more deal with structured data with tools and flexible tool extraction, and the last lesson covers the text editor tool. Counting the introduction, the section has 12 lessons, followed by a quiz on tool use.